**Decision guide: Claude Mythos 5.1 or another Claude model**

Claude Mythos 5.1, Claude Fable 5.2, Claude Opus 5.6, Claude Sonnet 5.6 and Claude Haiku 5.5 all have a 1M-token context window and 128K max output on the synchronous Messages API. The choice rests on other attributes. Prices below are input / output per million tokens. Adaptive thinking means the model decides how much to think, steered by the effort parameter, and default effort refers to the Claude API.

**Has your organization been verified by Anthropic?** If not, Claude Mythos 5.1 is unavailable to you. It is the same model as Claude Fable 5.1, with identical specifications and pricing, limited to verified organizations.

**Do you want the current Mythos model?** That is Claude Mythos 5.2. A migration guide covers the move from Claude Mythos 5.1.

**Do you want the listed specifications of Claude Mythos 5.1 at a lower price?** Claude Fable 5.2 costs $8 / $40 against $10 / $50, and keeps always-on adaptive thinking, `high` default effort and the June 2026 knowledge cutoff.

**Does more recent knowledge matter?** Claude Opus 5.6 ($4 / $20) and Claude Sonnet 5.6 ($2 / $10) have an October 2026 reliable knowledge cutoff. Both use always-on adaptive thinking and default to `medium` effort.

**Is the lowest token price the priority?** Claude Haiku 5.5 starts from $0.10 / $0.50. It has a June 2026 knowledge cutoff and `medium` default effort. Its thinking mode is adaptive, without the always-on label that the other four models carry.